The owner of a ferry company's passenger-help agent likes the idea of automated tuning but won't let a script start burning API money unsupervised. His developer has therefore been comparing settings by hand.

The Claude API skill's `hillclimb` command suits this case. It looks for a cheaper or more accurate setup by measurement, testing candidate changes such as the effort level, the model or a prompt edit against an evaluation set of tasks. Before any of that starts, `hillclimb` asks four questions and presents a plan. It then waits, and nothing is spent until the user approves. The developer can answer the questions, bring the plan to the owner, and give approval only once both agree on what the search will do.